**What happens to a conversation after feedback**

Wen, a physics master's student, catches Claude making an algebra slip in a derivation and wants to report it. He pauses out of curiosity: do his lab's chats end up teaching future models, and does reporting the error change that?

His lab is on the Claude Team plan for scientists, the discounted Team subscription for verified academic and non-profit research groups. By default, Anthropic doesn't train its models on user data from Team and Enterprise plans, and that default covers his workspace.

There are two exceptions. If a user explicitly opts in, or submits feedback, those conversations may be used to improve Anthropic's models or products. So if Wen sends feedback about the derivation, that conversation may be used this way, while his other chats stay under the default unless he opts in.